# Look-Alike FHIR Search Parameters Compared

Several FHIR search parameters come in pairs that are easy to confuse. The comparisons below follow the pagination reference in the fhir-developer skill, one of the skills in Anthropic's Claude for Healthcare plugin (GitHub repository anthropics/healthcare).

## `_offset` and `_page`

Both say where a page of search results begins, but they count differently.

| | `_offset` | `_page` |
|---|---|---|
| Meaning | Starting index | Page number, an alternative to offset |
| Counting starts at | 0 | 1 |
| Default | 0 | 1 |

Neither one sets the size of the page. That job belongs to `_count`, the number of results per page. Unlike the other two, `_count` has no fixed default in the reference: the server defines it, and it is often 10-100.

## `_elements` and `_summary`

These two modifiers change how much is returned. With `_elements`, the caller names the fields, and only those fields come back; `_elements=name,birthDate` returns just the name and the birth date. With `_summary`, as in `_summary=true`, the caller names no fields and asks for a summary view.

## `_include` and `_revinclude`

This pair brings in related resources, and the two differ in the direction of the reference. The `_include` modifier adds resources that are referenced, as in `_include=Observation:patient`. The `_revinclude` modifier works the other way and adds resources that reference the searched resource, as in `_revinclude=Observation:patient`. The reference gives both the same example value, `Observation:patient`, so the parameter name alone tells the two examples apart.